**What goes in `workflows.predefined_agents`? Can I list any agent I've created?**

Almost any. In Claude Managed Agents (beta), `workflows.predefined_agents` names existing agents that the threads of a dynamic workflow run can run. A dynamic workflow is one that the session's agent writes for itself, and a thread is a context-isolated event stream within the session. A listed agent runs with its own configuration, just as a roster agent does when a coordinator delegates to it. A translator agent with its own model and system prompt keeps both.

The exception is an agent that has `multiagent` set, of either type. Another agent can't list it in `workflows.predefined_agents`, and can't put it in a roster either. Use agents without a `multiagent` block as the workers.